**Q: A coworker says she shared a Claude plugin with me, but nothing seems different when I chat. Where did it go?**

It's waiting for you to switch it on. A plugin is a package of skills, connectors and sub-agents, and on Team and Enterprise plans a colleague can share one with you directly. Open Customize, go to the Plugins tab, and look in the Shared with you section. The plugin is listed there with your coworker's name on it, and it stays off until you enable it. After that, its skills behave exactly like the skills of any plugin you installed yourself.

Review the plugin before turning it on, just as you would any plugin that comes from outside Anthropic.